**Q: I wrote a hook for the Grep tool in Claude Code on my Mac, and it never fires even though Claude searches constantly. Doesn't Claude always search with Glob and Grep?**

Not on a Mac by default. Glob finds files by name pattern and Grep searches file contents, but on macOS, Linux, and WSL, Claude Code leaves both out of the default tool set. Claude runs `find` and `grep` through the Bash tool instead, and in Claude's shell those commands are embedded versions of `bfs` and `ugrep`.

As a result, those searches arrive at your hooks and permission rules as `Bash` calls, so a hook matching only `Grep` doesn't see them. Match `Bash` to catch them. Windows differs: there, Glob is part of the default tool set.